**Q: I'm writing my first output style for a Claude Agent SDK agent. I saved it as `executive.md` and was going to put "Executive" with a capital E in the header because it looks nicer. That's only a label, right?**

It's more than a label. An output style file, which is a markdown file in `.claude/output-styles/` that sets how the agent writes for an audience, starts with a simple frontmatter containing two fields: `name` and `description`. The `name` has to match the file's name exactly, and the match is case sensitive.

For `executive.md`, use lowercase `executive` and not `Executive`. In the Python SDK you then select it with `settings='{"outputStyle": "executive"}'` in `ClaudeAgentOptions`, along with `setting_sources=["project"]` so that the file is loaded.